The `/claim-chart` skill, in the litigation-legal plugin of Anthropic's claude-for-legal repository, states among its guardrails that elements are jurisdiction-specific. Its template library, kept in `references/element-templates.md` and consulted for civil charts, provides only a baseline element list. The controlling pattern jury instruction or statute controls, and Claude is told to confirm it with the user before mapping evidence to the elements.